**Telling guide links apart from credential inputs**

Not every field that Tres Finance lists for an exchange is something the user should fill in: some entries are links to integration guides. The tres-wallets-upload skill in the TRES Finance plugin for Claude Code has Claude show those entries as clickable links and leave them out of the credential questions. The test is the field's `mapping` property in the `exchangeRequiredFields` query results, where a value beginning with `https://` marks a guide link.